**Does the EFS role that purges media get to open the files before it deletes them?**

It does not. The media-erasure role in the Enterprise Frontier Safeguards (EFS) CloudFormation template, which Anthropic assumes with source identity `anthropic-efs-purge`, has exactly two grants on the customer-held S3 bucket:

- `ListMediaVersions` allows `s3:ListBucketVersions` when the prefix is `media/*` or `safeguards-data/media/*`.
- `HardDeleteMediaVersions` allows `s3:DeleteObjectVersion` on objects in those two folders.

The role has no `s3:GetObject` and no `s3:PutObject`, so it can neither read nor write objects. It also has no grant on the KMS key that encrypts the bucket. Its reach is limited to listing media versions and permanently deleting them, with nothing under `slab/` or any other folder.